Claude Tag, the Slack integration for Team and Enterprise plans, runs in a team's channels under the handle `@Claude`. The product name and the handle differ: the product is called Claude Tag, while the name that channel members tag in Slack is `@Claude`. Tagging that handle into a thread is how a person brings Claude in and assigns it a task.